Having just agreed to the terms for offering Anthropic's safeguards to client hotels, the developer of a travel-booking assistant wants proof that it worked before calling in her cloud team.

The signal for Enterprise Frontier Safeguards (EFS) on Claude Platform is a button in the Claude Console. She selects the organization that carries her customers' traffic, opens the Programs page at https://platform.claude.com/settings/programs, and looks at **Enterprise Frontier Safeguards**. A **Configure** button there means that the organization has access to EFS.

An absent button isn't necessarily a failure. She reloads the page after a few minutes. If **Configure** still hasn't shown up, her organization may be one of the cases that need another step, and she checks those before continuing with the setup.